**Anthropic runs Claude Platform on AWS, but we signed up through our AWS account. Does that cut us off from the Claude Console? I'd like to look at our workspaces.**

No, the Claude Console is available to you. It is Anthropic's web interface at `https://platform.claude.com/`, and customers of Claude Platform on AWS use it to view usage, cost, and workspaces. The difference is the way in: you sign in to it through the AWS Console.

Teams moving from Amazon Bedrock gain the Claude Console as part of the move, including quota visibility and usage analytics. The subscription itself and its billing are handled separately, in AWS Marketplace.